**Q: Steps in the enterprise-search `search` skill, in order?**

The `search` skill in Anthropic's enterprise-search plugin (anthropics/knowledge-work-plugins) opens its workflow with six numbered steps for Claude:

1. Check available sources, meaning the connected MCP tools such as chat or email.
2. Parse the user's query.
3. Decompose it into sub-queries, one targeted search for each available source.
4. Execute the searches in parallel.
5. Rank and deduplicate the results.
6. Present unified results.

No search runs until step four, after Claude has worked out what is connected and what the user wants. A seventh step follows these six and handles edge cases: ambiguous queries, no results and partial results.